**Q: I assumed the Jobber plugin for Claude can only search clients and jobs, and has no search for things like invoices or visits. Is that the case?**

No, search is broader than that. The Jobber plugin's listing in the Claude marketplace includes seven search tools: `search_clients`, `search_invoices`, `search_jobs`, `search_properties`, `search_quotes`, `search_requests`, and `search_visits`. Invoices and visits each have their own search tool, as do properties, quotes, and requests. The search tool names are plural, while the plugin's get tools use singular names such as `get_invoice` and `get_visit`. Both groups cover the same seven Jobber record types, so every type with a get tool also has a search tool.